**Q: If I archive a Managed Agents session, do its background workflows carry on?** Some of mine are paused, and I assumed those at least would be left alone.

**A:** No. Archiving the session ends workflow runs in Claude Managed Agents (beta), both running and idle ones. A workflow run is one execution of a program the agent wrote to run other agents. While running, it has five ways to end: the workflow completes, the agent stops it, it fails, its lifetime passes, or the session is archived. Being idle (paused) gives no protection. An idle run can end too, and the agent stopping it or an archive of the session are two examples of how.